**Briefing: Ticket Tailor on the Claude marketplace, in questions and answers**

*What is it?*
Ticket Tailor is a plugin with a listing in the Claude marketplace. The listing calls it an "Event platform for managing tickets, orders & more".

*Where is it found?*
The address is claude.com/marketplace/plugins/ticket-tailor. That page carries an "Add to Claude" link for adding the plugin, along with a list of the tools it provides for working with a Ticket Tailor box office account.

*Does it handle check-ins?*
Yes. Two check-in tools are listed. The first is `check_in_create` and the second is `check_ins_get`, which uses the plural form in its name.

*What does it offer for bundles?*
Bundles have three listed tools, one each for creating, updating and deleting: `bundle_create`, `bundle_update` and `bundle_delete`.

*Can it work with checkout forms?*
It can, through four tools. One of them, `checkout_forms_get`, is named for the forms themselves. The other three are named for form elements:

- `checkout_form_elements_get`
- `checkout_form_element_by_id_get`
- `checkout_form_element_update`

*How can the check-in and checkout tools be told apart?*
Both groups start with the letters "check", so the prefix needs a close look. Check-in tool names start with `check_in`, with an underscore after "check". Checkout form tool names start with `checkout_form`, in which "checkout" is written as a single word.